Anthropic's commerce blueprint contains two agents, a shopping agent and a merchant agent, and one customer quoted in "Building commerce agents with Claude" said its engineers had both running locally in well under an hour. Live conversations worked on the first attempt, by its account. The customer also ran the blueprint's Claude Code workflow twice and received two different architectures, each designed to what the team had asked for.